A developer who wants Claude to set its own reasoning depth per request (adaptive thinking) on Bedrock with Claude Opus 5.6 or Claude Sonnet 5.6 finds those models on Amazon Bedrock (bedrock-runtime), via the Messages API. Sixteen models are covered in all: Claude Fable 5.2, 5.1, and 5; Claude Mythos 5.2 and 5.1; Claude Opus 5.6, 5.5, 5, 4.8, 4.7, and 4.6; Claude Sonnet 5.6, 5.5, 5, and 4.6; and Claude Haiku 5.5.